Jorge Omar is writing a cleanup helper for a recipe-planning assistant. His draft function accepts a single argument, the identifier of the saved note to remove, and he is unsure whether that is enough to build the URL.

It is not. The Claude API's beta Delete a Memory endpoint needs two path parameters, both strings. The first, `memory_store_id`, identifies the memory store holding the memory and has the form `memstore_...`. The second, `memory_id`, identifies the memory being deleted and has the form `mem_...`. They fill the two slots of the path:

```
DELETE /v1/memory_stores/{memory_store_id}/memories/{memory_id}
```

Jorge changes his helper to take both values. The prefixes help him keep them straight: the `memstore_` value goes after `/memory_stores/`, and the `mem_` value goes after `/memories/`.